Hugo's company already sends a fixed `X-Team` header on model requests from Claude Desktop on 3P, set through `inferenceCustomHeaders`. He now wants users to pick their own team for cost tracking, and he wonders which value the gateway will see if both use the same header name.

The feature for user-chosen values is usage tags (beta), labels that administrators define in `usageTags` and users fill in. Giving a tag a `header` (Claude Desktop 19.28495.1 or later) sends its value to the model provider. When the name matches a header from `inferenceCustomHeaders` or a credential helper, the tag's header replaces it. A request without the tag keeps the original header.

With `"header": "X-Team"`, tagged requests carry the user's choice and untagged ones carry Hugo's fixed value. He must not name a header that carries a credential, such as `Authorization`.